**Quick check on the Zoom Events API: "Event actions" shares a scope with creating an event, yes?**

Correct. Both "Create an event" and "Event actions" use `zoom_events:write:event`, as listed in the granular OAuth scopes reference of the Zoom plugin for Claude (anthropics/knowledge-work-plugins). The other endpoints in the Zoom Events "Events" group each have their own scope: listing events uses `zoom_events:read:list_events`, getting an event uses `zoom_events:read:event`, updating one uses `zoom_events:update:event`, and deleting one uses `zoom_events:delete:event`. That makes six endpoints and five base scopes, and each scope has an `:admin` variant, such as `zoom_events:write:event:admin`.